**I'm nervous about calling delete on a channel through the Claude Tag API. Surely that wipes or archives the Slack channel too?**

It doesn't. Removal acts only on what Claude Tag holds about the channel. The Slack channel itself isn't deleted, archived, or modified, and every message in it stays exactly as it was.

What disappears is Claude Tag's data for that channel, including its settings, its sessions, and its memory (what Claude keeps about the channel between sessions). The API call isn't a special or more aggressive operation either: it performs the identical removal that an organization owner can carry out in claude.ai. Keep in mind that the Claude Tag API is a beta feature limited to Claude Enterprise organizations.